**I expected Anthropic to clear out our Cloud Storage bucket**

*I previously ran EFS on Claude Platform with S3, where Anthropic deleted expired objects for us. Now I'm on a project using Google Cloud Storage. Same arrangement, I take it?*

No, a different mechanism handles it. In a Google Cloud Storage bucket that serves as customer-owned storage for Enterprise Frontier Safeguards (EFS, in beta), the bucket's own lifecycle rules do the deleting. They delete each object of Sealed Safety Data after it's 28 days old, and they permanently remove it at least a day later.

Sealed Safety Data is the prompts, responses, and model reasoning encrypted in Anthropic's format. Customer-owned storage means that data sits in a bucket in your own cloud account instead of Anthropic-managed storage.